**Does `bash` use up one of my tool slots?**

*I'm budgeting tool entries for an agent that wraps our internal MCP servers. Do I subtract `bash`, `read` and every other built-in individually from the limit?*

No. An agent's `tools` array in Claude Managed Agents (beta) holds at most 256 entries, and the built-in toolset (the `agent_toolset_20260401` entry) counts as a single one. MCP tools wrapped as custom tools are counted individually: each `custom` declaration is its own entry, so a server with 40 wrapped tools uses 40 entries, not one. An agent that has the built-in toolset and nothing else besides wrapped tools has room for 255 of them. If your servers expose more, trim the list to the tools you intend the agent to use.